**Two variants from one starting point, reasoning intact**

Say a coding session has reached a decision point, and you want Claude to try both a quick patch and a full rewrite. With a preserved thinking model on the Claude API, send the same earlier history down both paths and add only new messages. "Do the quick patch" becomes the opening user message of its path, or a system message following that one. This is a fork. If a path needs altered history, thinking can't follow it there, and a summary is the starting point.